**Worked example: mocking a brokerage live with launch-your-agent**

Suppose a founder is using Anthropic's launch-your-agent skill in Claude Code to build an agent on Claude Managed Agents, and wants it to place stock orders. A brokerage is one of the connectors that the skill's mock-connectors reference anticipates, along with Slack, email, an issue tracker and the founder's own backend. The reference applies when such a connector can't be wired in the session, whether because the credential isn't on hand, OAuth is too slow or the founder wants to keep moving.

This founder wants to watch the agent decide on orders, so the custom-tool mock fits. A `custom` tool is defined on the agent, with the skill's template as its `input_schema`:

```jsonc
// broker.place_order  (mock / paper only — real execution is always a gated later version)
{"type":"object","required":["ticker","side","quantity","order_type"],"properties":{
  "ticker":{"type":"string"},
  "side":{"type":"string","enum":["buy","sell"]},
  "quantity":{"type":"number"},
  "order_type":{"type":"string","enum":["market","limit"]},
  "limit_price":{"type":"number"},
  "time_in_force":{"type":"string","enum":["day","gtc"],"default":"day"}}}
```

Four fields are mandatory, while `limit_price` and `time_in_force` are optional. The orders are mock or paper only, since the skill always leaves real execution to a gated later version.

Each call the agent makes surfaces as `requires_action`. It is answered in the session with a stubbed `user.custom_tool_result` such as `{"ok": true, "id": "mock_123"}`. This arrangement is good for shaping tool-call behaviour while the founder watches. It would be the wrong choice for an unattended schedule, because every call blocks until something answers it.

Finally, the skill has Claude tell the founder which mock it chose and why, and write the swap-to-real route into NEXT-DIRECTIONS: the MCP server, the vault credential type and the gate. For this mock style, the swap means replacing the custom tool with the real `mcp_toolset` entry.